A data team is drafting the architecture for an agent that debugs broken pipelines over hours-long sessions. The draft names Claude Mythos 5.1, says "Microsoft Foundry", and asks for the history to be boiled down after each resolved incident.

That last requirement matches on-demand compaction, a beta Messages API feature enabled by the `compact-2026-09-04` header. A request with `"compaction": {"type": "summarize"}` returns a signed summary block that replaces the earlier turns. The draft must also name the hosting. On Microsoft Foundry, Claude Fable 5.2, Claude Fable 5.1, Claude Fable 5, Claude Mythos 5.2, Claude Mythos 5.1 and Claude Mythos 5 are listed for the feature only on the offering hosted on Anthropic. The offering hosted on Azure lists no Fable or Mythos model.

The team can keep Claude Mythos 5.1 and use Anthropic hosting, or use Azure hosting with a listed model such as Claude Opus 5.5.